`com.anthropic.models.messages.ThinkingConfigAdaptive` is the import for adaptive thinking in the Claude API Java SDK, the mode recommended for Claude 4.6+ models, in which Claude decides when and how much to think. A built instance is a valid argument to `.thinking(...)` as it stands. The request builder has an overload for this type, which spares the developer from wrapping it in a union type.

```java
import com.anthropic.models.messages.MessageCreateParams;
import com.anthropic.models.messages.ThinkingConfigAdaptive;

MessageCreateParams params = MessageCreateParams.builder()
    .model("claude-opus-5-6")
    .maxTokens(16000L)
    .thinking(ThinkingConfigAdaptive.builder().build())
    .addUserMessage("What is 27 * 453?")
    .build();
```